**Big jump on our Claude app's eval and everyone wants to celebrate. Could the scoring itself be off?**

It could. The grader, the component that decides how each case scores, can be faulty, and its errors distort what you report. In one measured case, re-grading shrank a claimed +9-point win to +3. That is one observation and your eval may behave differently, but it shows how far a headline can move with no change to the app.

The clearest warning sign is a case that fails in every round. When you see one, suspect the grader first and audit how it scores that case. Only after the grader checks out is it worth reworking prompt content to make the case pass.